Sensitive health data could be passed by accident to another connector that a user has integrated with Claude. To protect against such inadvertent sharing, the user must give consent to each integration in any conversation that discusses data from Function, the lab testing service. This consent requirement is part of how Claude handles the Function Health connector.